**Upload to the Claude Files API worked. Now what does a complete Python request look like that asks a question about that PDF?**

Take the `id` from the upload response and supply it as `file_id` in a Messages request. One user message carries both parts: a `text` block with your instruction, then a `document` block that points at the file.

```python
file_id = uploaded.id

response = client.messages.create(
    model="claude-opus-5-6",
    max_tokens=1024,
    messages=[
        {
            "role": "user",
            "content": [
                {"type": "text", "text": "Please summarize this document for me."},
                {
                    "type": "document",
                    "source": {"type": "file", "file_id": file_id},
                },
            ],
        }
    ],
)
print(response)
```

`uploaded` is the object returned by `client.files.upload`. Keep these IDs server-side and never accept one from an end user, because uploaded files are accessible to the entire workspace.